**Staying inside a browser doesn't remove agent risks**

*Confining Claude to web pages instead of a whole desktop should make prompt injection a non-issue, right?*

It doesn't. The browser use tool (`browser_toolset_20260801`) inherits the general agent limitations of the computer use tool, and prompt-injection risk is one of them. Everything a live page supplies is untrusted input, and the actions taken on it can have real effects. Two other limits carry over as well: latency, and vision accuracy, which matters when working from screenshots. Review the computer use tool's limitations and the browser use tool's security considerations before you deploy.